The founder of a contract-drafting platform pays for all the Claude usage that his business customers generate. He has just added a Claude-account login and hopes that it will let him charge that usage to each customer.

The login won't do that. Sign in with Claude, a beta feature, handles identity: the app gets an ID unique to it and can ask for the person's name and email address. It gets no access to the person's Claude data, plan, or billing. The option that matches his goal is linked billing, which a platform offers in order to bill customers' Claude usage to their own organization. He can keep Sign in with Claude for sign-up and sign-in, and look into offering linked billing in his platform to move usage charges to customers' organizations.